Choosing among Claude Chat, Cowork, Code, the Microsoft 365 add-ins, the Claude Platform, and Claude Managed Agents is a practical question for financial firms, most of which, Anthropic said in May 2026, were running more than one Claude product. A product matrix indicating when to use each one is part of Anthropic's deployment guide for financial services.